Every time a reviewer fixes one of Claude's legal summaries, two items are worth keeping: the legal document that was summarized and the repaired summary. Start from the cases where the output fell short, and store each document together with its correction so that Claude can learn what you expected. Collected this way, the pairs form a fine-tuning dataset, the material on which the model is retrained. Note that Claude can currently be fine-tuned through Amazon Bedrock alone.